**The Claude Team plan as a shared place to work**

Anthropic describes the Claude Team plan as built for how teams work. At its center is a shared workspace, in which all teammates can collaborate with Claude on projects. Connectors are the means by which people in that workspace access internal knowledge.

Every seat on the plan comes with Claude Code. Anthropic does not present this as something for developers alone. It names two kinds of user as examples: a developer who is shipping features and a product manager who is automating workflows.

Each seat includes an amount of usage, and some people on a team may want more than that. When power users need usage beyond what their seats include, admins on the Team plan can purchase additional capacity for the team.

On the question of how content is treated, Anthropic makes its statement in these words: "Your data stays private—we don't train Claude on your content by default." The words "by default" are part of the statement, so it describes Anthropic's default handling of Team plan content.

Anthropic set out this description of the plan on January 28, 2026, when it announced updates to Claude Team. In that announcement the company lowered prices and introduced an annual discount for premium seats, one of the plan's two seat types alongside standard seats. The purpose, according to Anthropic, was to make the plan more accessible for growing teams, and the changes were available immediately.